**Linked organizations: accept the ZDR terms once or in each one?**

*We serve customers from several Anthropic organizations, all linked in the Verification Portal. How many times does our admin sign?*

Once. When the organizations from which you offer zero data retention (ZDR) to your end customers are linked in Anthropic's Verification Portal, an admin accepts the Platform Zero Data Retention terms in one organization, and it should be an organization on the Claude API. That single acceptance extends to each linked organization that is set to **Customer use**.

There's an exception to check against your list: HIPAA-ready organizations are left out, even when they're linked and set to **Customer use**.